Anthropic's guide "Using LLMs to secure source code" lays out how to run the find-and-fix loop on one's own code. Pick a service or package. Bootstrap a threat model (a decision about what counts as a vulnerability) from the code and docs, and go through the interview. Invest in building a sandbox of the environment, then scan. Verify the findings with an independent agent, triage them by your own criteria, and review everything rated high and above. Patch, and then re-scan periodically.